**Re-saving after a lapse: `attested` or `renewed`?**

*An attestation on our Security posture page lapsed, and I saved it again with the same value. My rule waits for `attested` in the Compliance API Activity Feed, since the old one ended. It never fired. Why?*

Your rule is watching the wrong action. When a save with the same value follows a `lapsed` activity, the `org_security_control_attestation_updated` activity records it as `renewed`, not `attested`. Match `renewed` to catch that case. Comparing the two status fields won't separate a lapse from a renewal either: on both `renewed` and `lapsed` activities, `status` equals `previous_status`. If an Accepted risk attestation lapses and is then saved again as Accepted risk, both activities show `accepted_risk` in both fields, so read `action` to tell them apart.